**A coworker told me skills are going away in Claude since the Skills tab is being replaced. Is that right, and how would I use one afterward?**

Skills aren't going away. In Claude's unified Plugins experience, where one Plugins page replaces the separate Skills, Connectors, and Plugins tabs, skills work as plugins. To use a skill, click the "+" button or type "/" in chat. Sharing continues too: you can still share skills.

The change is already live on Free, Pro, Max, and Ultra plans, on the web and in the Claude Desktop app. It begins a gradual rollout to Team plans on November 30, 2026, and comes to Enterprise plans in the following weeks.